The Rootly plugin for Claude includes seven skills, named alert-triage, deploy-check, incident-communications, incident-response, on-call, retrospective, and service-health. Each handles one kind of operational task. For instance, deploy-check recommends GO, CAUTION, or NO-GO on a proposed deploy, while retrospective prepares a Rootly post-incident review. The plugin appears in the Claude marketplace on claude.com.